**I'm reading through Claude's diff in the desktop Code tab and I've got notes on about five different lines. I typed one, hit Enter, and Claude didn't react. What am I missing?**

Pressing **Enter** only adds the comment; it doesn't send anything yet. In the diff view of Claude Desktop's Code tab, the flow goes like this: hover over a line, click the **+** that shows up next to the line number, write your note in the comment box, and press **Enter**. Repeat that on the other four lines.

Once your notes are in place, send the whole batch together with **Cmd+Enter** on macOS or **Ctrl+Enter** on Windows. Claude then reads the comments and edits the code accordingly, and its edits show up as a fresh diff for you to look over.